**Do memory tool edits show up in version history?**

*My understanding was that only my own API writes get versioned on Bedrock, and changes made through a memory tool don't. Is that right?*

No. On Amazon Bedrock, every change to a memory in a memory store adds one memory version, regardless of whether it came through the API or through a memory tool. A memory version is one entry in the memory's history, recording a single change and who made it, so both kinds of edit leave the same kind of record.

You can read any of those entries with the beta Claude API endpoint Retrieve a Memory Version:

```
GET /anthropic/v1/memory_stores/{memory_store_id}/memory_versions/{memory_version_id}
```

In the example response, the `created_by` field names a session actor and includes a `tool_use_id`.